Workload authorization grants in self-hosted Claude Managed Agents carry the identity of an agent, never that of a user. A grant contains:

- The agent's ID.
- A tenant ID and a workspace ID, both always `default` in the standard grant setup that Anthropic describes.
- Any scope set on a `wag` vault credential.
- Any `aud_tenant` value, meaning the authorization server tenant, set on that credential.